**Why every Confluence Cloud API call can return 404**

When each request to the Confluence Cloud REST API comes back as a 404, the base URL is worth checking. Jira on an Atlassian site answers at the site root (`/rest/api/3/...`), but Confluence on that same site does not. Anthropic's confluence-api skill, in the claude-tag-plugins repository, explains that Confluence paths need a prefix, and that leaving it out makes every call fail with 404. That prefix is `/wiki`, as in `https://your-domain.atlassian.net/wiki`.